**Q: We run two organizations on the Claude API and save conversations in one shared database. Can either org continue a saved Claude Opus 5.6 conversation?**

Not with the reasoning intact, unless the organizations are linked. A thinking block from Claude Opus 5.6 works only in the account that produced it or in a linked account. On the Claude API, "account" means organization. If you send the block from anywhere else, the API drops it.

With several accounts, replay each stored conversation through the one it originally ran in. If you need to move conversations between organizations that you own, ask your account team about linking them. This is a change to check when migrating from Claude Opus 5.5, 5, 4.8, 4.7, 4.6, 4.5 or 4.1, or from Claude Sonnet 5.